The PaperOffice plugin's listing in the Claude marketplace shows tool names that all begin with the prefix `po_`. The names shown include an AI-OCR tool, three anonymization tools, a compliance tool, analytics tools and BI (business intelligence) tools. A selection from those groups follows.

```
po_aiocr_analyze
po_anonymization_anonymize
po_anonymization_pii_detect
po_anonymization_redaction_apply
po_compliance_activate_worm
po_analytics_due_dates_get
po_analytics_financial_overdue_get
po_bi_dashboard_get
```